A developer building a kiosk app for a museum's remote tours has found the objects that start and stop audio and video on Linux. He now wants a preferences screen and wonders whether settings have their own objects.

They do. The Zoom plugin for Claude, in Anthropic's knowledge-work-plugins repository, maps three settings helpers in the Zoom Video SDK for Linux, grouped under the Level 2 feature helpers that branch from the `IZoomVideoSDK` singleton. `IZoomVideoSDKAudioSettingHelper` comes from `getAudioSettingHelper`. `IZoomVideoSDKVideoSettingHelper` comes from `getVideoSettingHelper`. `IZoomVideoSDKShareSettingHelper` comes from `getShareSettingHelper`.

Each is a separate type from the similarly named feature helper: `getAudioHelper` returns `IZoomVideoSDKAudioHelper`, while `getAudioSettingHelper` returns `IZoomVideoSDKAudioSettingHelper`. The video and share pairs follow the same pattern, with "Setting" marking the settings version.